**Q: I've run student clubs before, so I know how much work they take. What does Anthropic say a student gets out of joining a Claude campus program?**

Anthropic lists three benefits. The first is access to AI workshops led by the Anthropic team, where ambassadors gain AI skills while collaborating with Anthropic's teams to bring AI fluency to campus. The second is community: connecting with other students from around the world who see the potential for AI to expand human flourishing. The third is a feedback channel, meaning the chance to engage Anthropic teams on Claude features or product ideas. Anthropic says ambassadors' input can influence Claude's development. Selected ambassadors also receive a USD3,600 cash stipend, subject to program terms.